Support tickets for an invoice-summarizing app all say "something went wrong." To show better messages, the developer started decoding the JSON of each failed Claude API response by hand and hunting for phrases in it.

Anthropic's SDK made that work unnecessary on November 4, 2026, when it added error codes. From that release, every API error the SDK raised carried three things: the API's error code, its message, and its details. Code could handle a single cause of an error without parsing the response body. For the invoice app, that means branching on the specific cause and logging the message and details that arrive with the error. The condition was an upgrade: error codes required the latest version of the SDK. Each code also got its own exception class, or a constant in Go.